**Options for Claude for M365 when Bedrock is in GovCloud**

An organization whose Amazon Bedrock access sits in an AWS GovCloud (US) region cannot connect Claude's Office add-ins to it directly. It can instead consider routing requests through a gateway that it operates, keeping in mind that the combination of a gateway and Bedrock in GovCloud is untested by Anthropic. The unsupported connection path is Bedrock direct, and the alternative path is named LLM gateway.